**Q: Who exactly counts as a "customer without EFS" on Claude Platform, and does it cover someone we're taking off Enterprise Frontier Safeguards?**

The term covers a platform's end customer who isn't eligible for Enterprise Frontier Safeguards (EFS), or who gets neither EFS nor zero data retention (ZDR) from you. Serving one takes three steps. Create a user profile if they don't have one yet. Leave that profile unmarked, meaning you don't mark them as eligible. Then send their requests with the profile's ID through the workspace without EFS. If Access Transparency is on for that workspace or your whole organization, Anthropic can refuse those requests, so ask your Anthropic account team first.

A customer who is already on EFS is handled differently: follow the separate procedure for moving a customer's traffic off EFS.